A junior accountant is tidying a transaction spreadsheet before uploading it to TRES Finance. She would like to move the hash column to the front, shorten "Organizational Wallet" to "Org Wallet", and lowercase a few headings for consistency. Is any of that safe?

No. The tres-upload-tx-header-validation skill in the TRES Finance plugin for Claude Code says the 17 header names of the bulk transaction upload CSV must be used verbatim, with exact spelling, spacing and title case, because they are display names and not field keys. The order must be kept too, running from column A to column Q:

```
Year,Month,Day,Time,Organizational Wallet,Participating Wallet,Network,Direction,Financial Action,Asset Identifier,Amount,Fiat Value,Fiat Currency,Transaction Hash,Transfer ID,Function Name,Method ID
```

So `Year` stays in column A, `Method ID` stays in column Q, and `Transaction Hash` keeps its place between `Fiat Currency` and `Transfer ID`.